# Writing guide: layering standing guidance in Claude Tag

The `instructions` setting holds standing guidance that Claude reads in every Claude Tag session. You can write it through the Claude Tag API, a beta for Claude Enterprise organizations.

**Write each level as an addition.** A channel's text doesn't replace broader text. All levels are joined from broadest to nearest, separated by a blank line. Suppose the workspace says "Use British spelling." and the channel says "Summarize threads as bullet points." With no instructions in the Slack defaults, the text that applies is:

```text
Use British spelling.

Summarize threads as bullet points.
```

Copying the workspace's sentence into the channel would only make it appear twice.

**Stay within the limit.** The value you send can be up to 8,192 characters, measured once leading and trailing white space is trimmed. The `model` setting also has a cap, at 128 characters.

**Send only what you're changing.** Update Slack Channel and Update Slack Workspace need a `settings` object (`Settings` in C# and Go), while Set Up Slack Channel treats it as optional. Every setting inside is optional, so this body is enough:

```json
{
  "settings": {
    "instructions": "Summarize threads as bullet points."
  }
}
```

The response lists all six settings regardless.

**Know what a refusal costs.** If overlong instructions travel with a valid `model`, the model isn't saved either: a single refused value stops the whole request's settings from being stored. When the request was a channel setup, the channel stays set up.

**Check the right field in claude.ai.** The setting appears as **Channel instructions**. The field named **Instructions** belongs to a Bundle and is separate from the six settings.